# Claude Tag in Slack: questions from channel members

Claude Tag is Claude working in Slack. These answers cover actions a channel member takes directly.

**I gave a reply a thumbs-down and the thread went quiet. Why?**
Selecting the thumbs-down button under one of Claude's replies mutes that thread.

**I forgot the mention, so I edited my message to add `@Claude`. Will Claude respond?**
No. An edit doesn't trigger a response. Delete that message and send a fresh one with `@Claude` included.

**Can I take a break from the cards labeled "From Claude, only you can see this"?**
Those are private suggestions, offers of help that only one person in the channel can see. Choose **Mute for a week** from the **⋯** menu on one of them. The channel's Configure page opens, and you get no suggestions for 7 days in any channel of your organization. Your coworkers still receive theirs.

**How do I get suggestions back sooner?**
Find the "Suggestions muted for you" bar on the Configure page of any channel and select **Unmute**.

**My suggestion has no ⋯ menu. What now?**
The menu is missing when the channel has no Configure page. A mute you set from another channel's suggestion covers this channel too.

**Quieting Claude hasn't been enough. Can I take it out of the channel?**
Run this in the channel:

```text
/remove @Claude
```

Afterward Claude can neither read nor post there. The command is open to any member unless your Slack admin restricts it. Admins can go further, up to full removal from the workspace.